To tell the client which step a slow tool has reached, a Model Context Protocol (MCP) server written with the Python MCP SDK can send a log message in the middle of the work. A research tool might announce that it has gathered its sources and is now writing the report. The method for this is `context.info()`, called with `await` on the tool's `Context` argument:

```python
sources = await do_research(topic)
await context.info("Writing report...")
results = await generate_report(sources)
```